Tests for modernized code are run again from clean, and the full suite is run rather than a subset. Before that run, `target/`, `build/`, `bin/`, `obj/`, `__pycache__/`, `.pytest_cache/` and `.jqwik-database` are removed for each module; the stack's own clean command is an alternative if it works offline. Maven runs get the extra flag `-Dmaven.test.failure.ignore=true`, and an uplift uses whichever command `BASELINE.md` records. Claude follows these steps under the `modernize-verify` command of Claude Code's code-modernization plugin.